A site reliability engineer is working through a late-night fix with Claude and needs a stored login that his team keeps in Delinea. He would like to locate the right entry and put it to use, but he doesn't want the actual password on display while he works.

The Delinea Secret Server plugin, listed in the Claude marketplace, is described as handling this case. According to its listing, the plugin lets users "find and use secrets without exposing passwords." A secret here means a stored credential, and the claim has two parts: the secret can be looked up, and it can be used, with the password staying unexposed. This is the listing's own description of the plugin, which connects Claude to Delinea Secret Server and the Delinea Platform.